Claude Design, which Anthropic built for visual work, became available inside Claude conversations on September 16, 2026, in beta on paid plans. That addition did not alter standalone use of the product. Anthropic's announcement of the merger of Claude Cowork and chat put it this way: "If you use Claude Design on its own, it keeps working as before."